**A channel with its own model where Claude is still disabled**

A Slack channel can pick `claude-opus-5-6` as its model and yet have Claude turned off, because its workspace set `enabled` to `false`. The same channel may carry the instruction "Be brief." from the Slack defaults, the organization-wide values set in claude.ai. An inherited channel read in the beta Claude Tag API (Claude Enterprise organizations only) labels these three origins in `sources` as `slack_channel` for the model, `slack_workspace` for `enabled` and `slack_default` for the instructions.